At a bakery's ordering kiosk, replies are one line long, and the developer tries to switch Claude's reasoning off entirely on Claude Sonnet 5.6. The TypeScript request includes `thinking: { type: "disabled" }` and is rejected with a 400. Lowering the effort does not help, and neither does supplying a small thinking budget.

On Claude Opus 5.6, Claude Sonnet 5.6 and Claude Opus 5.5, extended thinking is always on in the Claude API. `{ type: "disabled" }` returns a 400 at every effort level, and a thinking budget returns a 400 too. Two forms are valid and equivalent: leaving `thinking` out, or sending `{ type: "adaptive" }`. Depth is set through `output_config.effort`. The same shape on Claude Opus 5.6:

```typescript
const response = await client.messages.create({
  model: "claude-opus-5-6",
  max_tokens: 16000,
  output_config: { effort: "low" },
  messages: [{ role: "user", content: "Two rye loaves, please." }],
});
```